Sparing users from deciding where a shared prompt prefix ends, and implicitly allowing the cache to be updated, were the benefits credited to one caching option for sampling (server requests for model output via the client) in the Model Context Protocol (MCP). The possible costs were harder implementation and more wasted storage. SEP-1577, created on 2025-09-30, mentioned the option only as later work beyond its scope. It described it as a "whole prompt" or prompt-prefix cache identified by an explicit key, following the OpenAI API.